# Design note: how Claude gets an OAuth client identity on our MCP server

**Context.** Our remote MCP (Model Context Protocol) server will use OAuth 2.0 in Claude, so Claude must be registered as a client of our authorization server. This note compares the options.

**Option A: `oauth_dcr`.** This is OAuth 2.0 with Dynamic Client Registration (DCR), defined in RFC 7591. Claude supports it by default.

**Option B: `oauth_cimd`.** This is OAuth 2.0 with a Client ID Metadata Document (CIMD), also supported by default. There is a condition: Claude normally picks CIMD only when the authorization server metadata advertises both of the required CIMD values. With either one missing, Claude falls back to DCR.

**Option C: `oauth_anthropic_creds`.** This is OAuth 2.0 with Anthropic-held client credentials. It is supported, and we would enter the client in the developer portal.

**Rejected: a `client_credentials` grant.** Claude doesn't support this machine-to-machine grant. Option C is its consent-gated alternative.

**Rejected: `none`.** Claude supports authless servers by default too, but such a server accepts requests from anyone with its URL, and we want users to sign in with their own accounts.

**Constraint on every OAuth option.** Our metadata can name several servers in its `authorization_servers` list, but Claude uses only the first entry. The server we prepare for Claude has to be listed first.

**Decision.** We will use Option B, put our main authorization server first in `authorization_servers`, and confirm that its metadata advertises both CIMD values so that Claude doesn't fall back to DCR.